On Team and Enterprise plans, Claude Code doesn't allow continuing a local session from a phone or browser until the organization opts in. Before that, attempts to use Remote Control end with "Remote Control is disabled by your organization's policy". If no other policy cause applies, the fix belongs to an Owner, who goes to claude.ai/admin-settings/claude-code and switches on the **Remote Control** toggle. The setting is server-side and belongs to the organization.